Running out of daily Zoom API allowance sooner than expected traces to one shared quota for the Heavy and Resource-Intensive endpoint categories. Being refused with HTTP 429 on the day's very first call points to a different app on the same account having spent it. Numbers that do not match the docs are a cue to confirm whether the account is Free, Pro or Business+. These diagnoses come from the gotchas listed in the rate-limits reference of the Zoom plugin, in Anthropic's knowledge-work-plugins repository.